**New to this job and I inherited an `axt-verify` cron entry. How can I tell whether it's current?**

Ask the binary itself:

```bash
axt-verify version
```

That prints the release you are running of `axt-verify`, Anthropic's open-source verifier for the Access Transparency transparency log (beta). Compare it with the releases that rebuild the latest leaf version, meaning the newest format for log entries. For leaf version `0x02`, those are `v0.2.0` and later.

When your release is not one of them, upgrade to one that is. Should no such release be published yet, upgrade as soon as it appears. A fresh installation gets the newest release, so this check matters mostly for hosts like yours that were set up earlier.